Gareth manages a garden center and has heard that Claude comes in several forms. He is not a programmer. He wants to brainstorm a spring promotion, get help wording a staff notice, look into his sales figures and end up with a document he can print, and he does not know which form to open.

Claude.ai is the place to start. Together with its associated mobile and desktop apps, it is the primary way most people interact with Claude. It is ideal for conversations, writing assistance, research, analysis and creating files, which covers everything on Gareth's list. In Claude.ai he can ask questions, brainstorm ideas for the promotion, and create and edit documents such as the notice. He can use it on the web or choose the desktop or mobile app.